**Changing the color mode of the Claude Console**

The Claude Console is the web interface for Claude Platform at platform.claude.com. A user can change its color mode, which is the appearance setting of the interface, from within their Console account. The change takes three steps.

1. **Log in.** Sign in to your Console account first, because the setting is changed from inside the account.
2. **Open the general settings page.** Go to platform.claude.com/settings/general. The Appearance setting is on this page.
3. **Pick a mode.** Under Appearance, select System, Light, or Dark.

Those three options, System, Light, and Dark, are the color modes that the Claude Console offers. To try a different one later, return to the same page and make another selection under Appearance.

As an example, take a developer who wants the Claude Console in its dark color mode. She logs in to her Console account, enters platform.claude.com/settings/general in the browser's address bar, finds the setting labeled Appearance, and selects Dark. If she later prefers the light color mode, she opens the general settings page again and selects Light. The third entry, System, is chosen in the same way and in the same place.

The label to look for on the page is Appearance, and the address to remember ends in /settings/general.